**Can I tell if somebody viewed a tunnel's connector secret?**

Yes. Anthropic's Compliance API logs a `tunnel_token_revealed` activity when the Cloudflare connector secret for a tunnel is revealed to the caller. You read it from `GET /v1/compliance/activities` like any other activity.

The record includes two string identifiers: `tunnel_id`, which tells you which tunnel was involved, and `tunnel_token_id`, which identifies the tunnel token. It also has an `actor` field describing the actor for the activity. To retrieve only reveal events, pass the type filter:

```
GET /v1/compliance/activities?activity_types[]=tunnel_token_revealed
```